# Choosing a console control for MCP servers in Claude Code

The **Connectors** page of the Enterprise Admin Console (**Organization settings > Desktop 3P**) has three fields that decide which MCP servers Claude Code in the terminal uses. A remote server is reached at a URL, and a local server is one that Claude Code starts over stdio.

**To permit only approved remote servers, use Allowed plugin MCP servers.** Claude Code connects only to remote servers whose URL matches an entry. Built-in servers and the computer's managed servers are exempt. Servers in developers' and projects' settings are ignored.

**To shut out particular remote servers, use Blocked plugin MCP servers.** Claude Code won't connect to a remote server whose URL matches an entry, even one that a developer added. If the developer's server is already running when you block it, it keeps answering in that session.

**To stop local servers, turn off Allow local MCP servers.** Claude Code 2.1.335 or later then doesn't start stdio servers added by developers, projects, or plugins, including plugins from your **Plugin marketplaces**. In sessions that use the developer's sign-in to your organization, the switch also holds in VS Code, in `claude -p` scripts, and in Agent SDK apps. It has two gaps:

- Servers reached at a URL, including a `localhost` address, aren't covered.
- A local server from developer or project settings that is running when you turn the switch off continues until the session ends.

These controls interact. An `allowedMcpServers` list in the JSON on the console's **Claude Code** page can keep a local server running while the switch is off. Claude Code ignores that list if **Allowed plugin MCP servers** is filled in, and the local server doesn't start.